`ZOOM_MCP_ACCESS_TOKEN` and `ZOOM_DOCS_MCP_ACCESS_TOKEN` are environment variables that hold tokens for the MCP connectors bundled with the partner-built Zoom plugin for Claude. The plugin's zoom-mcp runbook tests whether they are exported with two shell commands:

```bash
echo "${ZOOM_MCP_ACCESS_TOKEN:+set}"
echo "${ZOOM_DOCS_MCP_ACCESS_TOKEN:+set}"
```

When a command produces empty output, the relevant token still has to be exported. The instructions for doing that are in the skill's `concepts/oauth-setup.md` guide.